**The "Update" button for Claude billing details**

The "Update" button next to the payment method in Settings > Billing edits the billing details of an existing paid Claude subscription (Pro, Max, or Ultra) purchased on the web. Open Settings by clicking your initials or name in the lower left corner, then go to Billing. Clicking "Update" opens the payment update form, where you enter the new billing details. Click "Update" again to save them. The updated payment method is charged the next time the subscription renews.